The function `assess_risk_level(message, unsafe_categories)`, from Anthropic's Python content moderation examples, has Claude evaluate how risky one message is. Its two inputs are the text to assess and the list of unsafe category names. It builds a prompt, sends it through the Claude API, parses the JSON reply into `assessment`, and ends by returning three values:

```python
risk_level = assessment["risk_level"]
violated_categories = assessment["categories"]
explanation = assessment.get("explanation")

return risk_level, violated_categories, explanation
```